**Q: Long research job, split over several Claude Managed Agents sessions. Won't session two just pick up whatever session one worked out?**

Not by default. In Claude Managed Agents, every session opens with a fresh context, and whatever state the agent built up disappears when the session ends. Session two starts without the findings from session one.

To carry knowledge forward, use a memory store, a beta feature that gives the agent persistent memory across sessions. It is a collection of text documents that you attach to a session. The agent can write its conclusions there during the first session, and a later session with the same store attached can read them back.